**Why can't `prefix_diff.py` show me what went wrong with a `foreign_prefix` failure?**

There is no pair diff to show, because the replayed block came from a different conversation. In Claude API preserved thinking, a `thinking` block's signature records the conversation it was produced in, and replaying it elsewhere is reported as pattern `foreign_prefix`, kind `unrelated`.

That label appears on long conversations. On a short one, the same bug is reported as an ordinary kind `multiple` with pattern `system_and_tools_changed`, so the absence of `foreign_prefix` doesn't rule it out. Investigate how session keys are built and how multiplexed stores separate conversations. The fix is to correct the session keying.